A "next phase" backlog is the tool that Anthropic's Enterprise AI Transformation Guide recommends against scope creep in AI pilots. Scope creep threatens pilot timelines when teams discover additional applications mid-implementation. Documenting new ideas in the backlog, rather than expanding current scope, preserves the integrity of the pilot timeline while ensuring good ideas aren't lost.